An eval was just built for a Claude-powered app, and the baseline score sits visibly below what the app could reach. In that situation the recommended aim for iterative improvement is the plain one: make the eval's main number higher. Both conditions belong to the recommendation, the eval being new and the score having clear room. In the `/claude-api hillclimb` workflow, this choice appears in the goal question as raising the headline metric, alongside the cost, latency and model-migration options.